**Q: What's the difference between `Needed one of:` and `Needed:` in Compliance API errors?**

Both appear in a 403 Forbidden (`permission_error`), returned when the key in `x-api-key` is valid but carries no scope that the endpoint accepts. `Needed one of:` comes from a read endpoint, and any single scope in the list is enough. `Needed:` comes from a delete endpoint, which requires the scope shown. `Got:` lists what your key carries.

```json
{
  "error": {
    "type": "permission_error",
    "message": "Missing required scopes. Got: ['read:compliance_activities'] Needed one of: ['read:compliance_user_data', 'read:org_audit']"
  }
}
```

Here the key holds only `read:compliance_activities`, while the endpoint accepts either of the other two scopes. Reading the message spares you a trip to the Claude Console or claude.ai. In code, match on status and `error.type`, because message text might be reworded.